**MCP Apps support in Claude (web) and Claude Desktop**

Claude on the web (claude.ai) and Claude Desktop both support MCP Apps, the interactive UI applications served by Model Context Protocol servers. Using either one during local development comes with a condition: the MCP server has to be exposed to the internet. The server can keep running on the developer's machine while a tool like `cloudflared` tunnels traffic through to it.